**Allowing every path on one MCP host in Claude Code**

To let remote MCP servers at any path on a single domain load, an administrator can write `https://mcp.example.com/*` or simply `https://mcp.example.com`. The bare form isn't limited to the root of the site, since a pattern lacking a path accepts all paths. Neither form opens other ports, and both stop at 443, the default for `https`. This is how Claude Code reads the `serverUrl` value in entries of the `allowedMcpServers` list.